# Planning memo: adding a "change tone" button to a Claude Sonnet 5 assistant

The assistant runs on Claude Sonnet 5 through the Messages API with thinking and prompt caching. The proposed button lets a user switch the assistant's tone partway through a chat.

**What already works.** Ordinary typed messages do not disturb cached thinking on this model. Claude Sonnet 4.6 and later Sonnet models, Claude Opus 4.5 and later Opus models, Claude Haiku 5.5, and all Claude Fable and Claude Mythos models keep earlier thinking blocks by default when user content other than tool results is added, so the cache stays valid. Other models strip all previous thinking blocks at that point and invalidate the cache.

**The obstacle.** The cache-preserving way to add an instruction is a mid-conversation system message. On a supporting model, the instruction is the text of a message appended to the history, as in this Python line:

```python
messages.append({"role": "system", "content": "Use a formal tone from here on."})
```

Claude Sonnet 5 does not support these messages.

**Option A: migrate.** Move to a model that supports mid-conversation system messages. The top-level system prompt is never touched, and the cached prefix continues to match.

**Option B: edit in place.** Stay on Claude Sonnet 5 and rewrite the system prompt on each button press. The cache is invalidated from the system level on, and editing tools would invalidate it from the tools level on.

**Risk attached to editing.** On models with preserved thinking, changing the system prompt, the tools or an earlier message can lead to a 400 error for a request that sends thinking blocks back. That risk has to be checked for whichever model ends up receiving edited requests.